# Review: a teammate's Claude Code onboarding notes

A teammate proposed these notes for using Claude Code on a shared project:

```text
1. Tell Claude our test conventions once; later sessions will have that chat.
2. Long sessions get summarized, and we can't influence the summary.
3. To remove the Co-Authored-By line, set includeGitInstructions to false.
```

**Comment on line 1.** This is incorrect. Claude Code sessions are independent, and every new session opens with a fresh context window that lacks the history of previous ones. Put the conventions in CLAUDE.md, where users keep their own persistent instructions. Auto memory is the other mechanism that crosses sessions, and Claude uses it to persist its own learnings.

**Comment on line 2.** The summarizing step is called compaction, and we can steer it. One option is a "Compact Instructions" section in CLAUDE.md:

```markdown
## Compact Instructions

Preserve the list of failing tests and the decisions about the API.
```

The other is running `/compact` with a focus, as in `/compact focus on the API changes`.

**Comment on line 3.** Two settings are being blended here. The one for changing or removing the commit and pull request attribution lines is `attribution`. Setting `includeGitInstructions` to `false` removes Claude Code's built-in commit and pull request instructions. Since the goal is the attribution line, point readers to `attribution`.

**Suggested rewrite:**

```text
1. Test conventions go in CLAUDE.md, because new sessions start fresh.
2. Steer compaction with "Compact Instructions" or /compact with a focus.
3. Change or remove attribution lines with the attribution setting.
```